A shortfall of about 15-20% on typical text is what results when Claude tokens are estimated with OpenAI's tokenizer. The error runs low, so a prompt looks smaller than it really is for Claude, and code or non-English input is undercounted by much more. The tokenizer in question is `tiktoken`, and it should be kept out of Claude token estimates. Prompts for Claude are measured with the Claude API's `count_tokens` endpoint, using the same model ID as the inference call.